**Q: I assumed `options` works on any `userConfig` field, so I put it on a multi-value field in my Claude Code plugin. Now the plugin won't load. What are the rules?**

The `options` key, which limits a prompted plugin setting to a fixed list, is narrower than that. It applies only to a field of type `string` that isn't marked `multiple` or `sensitive`. Every option must be a plain label between 1 and 64 characters long. The field also needs one of two things: a `default` equal to one of the listed values, or `required: true`, which forces the user to choose.

Breaking these rules makes the plugin fail to load. Run `claude plugin validate` in your shell, and it reports anything else it rejects. Using `options` also requires Claude Code v2.1.271 or later.